The Claude Startup Stack is a set of offers from AI-native companies building on Claude. It is available to members of Claude Startups, Anthropic's program for early-stage founders. The offers span five areas: sales, design, data, meetings, and engineering. A member redeems each offer with a code in the Claude Console.